**The MCP Inspector CLI and TUI callback**

The MCP Inspector's CLI and TUI (terminal interface) share one default OAuth callback:

```
http://127.0.0.1:6276/oauth/callback
```

It is a dedicated loopback listener, so it does not collide with a web Inspector that is already running. Any identity provider (IdP) that requires pre-registered redirect URIs needs this URL registered before the CLI or TUI is used. The default is predictable on purpose, so one registration can be reused.